**Same content array works in one spot, fails in another. Why?**

*`[search_result, text]` as user content: OK. Identical array inside `tool_result`: validation error. Claude Messages API.*

That is expected, because the mixing rule depends on where the blocks sit. At the top level of a user message, `search_result` blocks can appear next to any other content block, including text, image and document blocks. A `tool_result` content array is stricter. As soon as one of its blocks is a `search_result`, all of its blocks must be `search_result`, and any other type in that array returns a validation error. If one helper builds content for both placements, give it a separate path for tool results that emits only search results.